**I'm new to Claude Models on Google Cloud (Anthropic managed). One of our services must never touch another team's resources. What's the right setup?**

Put those resources in a separate Google Cloud project. A second workspace in the same project won't do it, because identity and access management (IAM) roles are granted on the project and apply to every workspace inside it.

Expect some extra setup. Each Google Cloud project has its own Anthropic organization, so you repeat the account setup for Claude Models on Google Cloud (Anthropic managed) in every project you add. Start from step 2 of that setup, which is enabling the services.